Moving a workspace developer up to `workspace_admin` from Python involves two IDs, and their positions are easy to swap. For a role change in the Claude Admin API, the `user_...` value leads and the `wrkspc_...` value is passed by keyword, whereas adding or listing workspace members puts the workspace ID first. Claude Console organizations send the request with an access token in `ANTHROPIC_AUTH_TOKEN` after unsetting `ANTHROPIC_API_KEY`. The SDK call is `update` under `client.organization.workspaces.members`.

```python
client = anthropic.Anthropic()

promoted = client.organization.workspaces.members.update(
    "user_01WxYzAbCdEfGhJkMnPqRsTu",
    workspace_id="wrkspc_01JwQvzr7rXLA5AGx3HKfFUJ",
    workspace_role="workspace_admin",
)

print(f"{promoted.user_id}: {promoted.workspace_role}")
```